A warning with specific remediation advice can appear just before one of Claude's edits proceeds, without the user having typed any command to request it. The trigger is Claude attempting to write code that contains potentially unsafe patterns. This behavior comes from a pre-tool hook that runs automatically ahead of the edit, supplied by the Claude marketplace plugin Security Guidance.